**What a `user_actor` identifies**

`user_actor` is the `actor` type that the Safety Cases API (beta, part of the Compliance API) returns on Claude Platform when a flagged message was sent with a personal key or a user's sign-in. It identifies the account, which is not the same as identifying the person who wrote the prompt. Its `email_address` is always `null` for an organization that has no parent organization. Other organizations can see `null` there too.